Managed settings keys like `permissions.defaultMode`, `modelPicker`, and `policyHelper` have no effect on devices in some Claude for Government organizations, and helper commands like `proxyAuthHelper` don't run there. The organizations affected are those with no **Claude Code** section on their **Config** page. Release 2026.11.24.1 made this breaking change to the Claude Code command-line tool, and in the same organizations it ended the tool's contact with `api.anthropic.com` ahead of web page fetches after sign-in.